Following a database move, a site reliability engineer at a telecom billing provider scripts a repository update across every Claude configuration in Slack. All succeed except the one tied to the on-call rotation, which returns `400` `bundle_on_call`.

The code identifies the on-call Bundle, the Claude Tag Bundle that claude.ai attaches as part of an on-call setup. The Claude Tag API (beta, Claude Enterprise organizations only) lets a script list and read that Bundle, which is why it entered the loop. Changing its contents, meaning instructions, repositories, plugins, credentials, or domain entries, is refused. The engineer should catch `bundle_on_call`, skip that Bundle, and request the change in claude.ai. Organization owners and Claude Tag admins edit Bundles there, and on-call members can make limited changes to some Bundles.